A video production company runs some of its agent workers on dedicated rendering machines, separate from its main deployment of self-hosted Claude Managed Agents. The upgrade checklist covers the sandboxes in the cluster, and an engineer asks what to do about those machines.

Workers that run outside the sandbox chart on Kubernetes, or outside the stack on Docker Compose, have their own step. After clients stop sending messages and no session is running, stop each of those workers' sessions gracefully.

Two details matter. The stop requests go to your own server, not to `api.anthropic.com`, so the engineer checks which address the requests use. Then wait until no work item is `stopping` before continuing.

Once that wait ends, a Kubernetes deployment moves on to stopping the dispatcher, which manages sandboxes. A Docker Compose deployment lets idle sandboxes save their memory store files.